**root-cause-capa: verifying time alignment**

The root-cause-capa skill in Anthropic's Claude for Manufacturing plugin does not let Claude assume how each data source keeps time. It tells Claude to read the per-source clocks and the measured skew between them from the `## Plant context` block, then to confirm the alignment against an event that is visible in two sources. When alignment cannot be verified, the instruction is to refuse to correlate and to state which conclusions survive regardless. Lot clustering is the skill's example of such a conclusion, since it does not depend on the clocks.